Claude Academy is available at academy.claude.com or through the "Learn more" tab in the Claude profile menu. Anthropic intends it both for individuals who use AI in their day to day and for leaders driving organizational transformation. Learners get recommended courses based on their areas of interest and the learning they have completed, and they can track course completion and badges.